# The IB Deck Checker: purpose and scope

The `ib-check-deck` skill, titled "IB Deck Checker", is a quality checker for investment banking (IB) presentations. It ships in the Pitch Agent plugin of Anthropic's GitHub repository `anthropics/financial-services`. The skill directs Claude to read every slide of a pitch deck or client-ready presentation and then report findings across four dimensions:

1. Number consistency across slides
2. Data-narrative alignment, meaning whether the written claims match the data
3. Language polish against IB standards
4. Visual and formatting quality control (QC)

## When it applies

The skill's description says to use it whenever a user asks to review, check, QC, proof or do a final pass on a deck, a pitch or client materials. Less formal requests count too, such as "check my numbers", "reconcile figures across slides", "is this client-ready" and "what am I missing before I send this out".

## Where it runs

Two environments are supported, and Claude is told to work out which one it is in before starting. In the PowerPoint add-in, the material is the live open deck. In chat, it is the uploaded `.pptx` file. The skill only reads and reports and makes no edits, so the workflow is the same in either place.

## What it produces

The report follows the structure in `references/report-format.md` and grades each finding at one of three severities. Critical findings are number mismatches, factual errors and data that contradicts the narrative, and they block client delivery. Important findings concern language, missing sources and terminology drift, and they should be fixed. Minor findings are polish: font sizes, spacing and date formats.